# Go/no-go checklist before pointing production at `claude-fable-5-2` or `claude-mythos-5-2`

Use this list when code written for Claude Fable 5.1 is about to call Claude Fable 5.2 or Claude Mythos 5.2. At their November 9, 2026 launch, Anthropic named four changes from Claude Fable 5.1 that could break code on both models. Three of them produced a 400 error, and one produced no error at all.

- [ ] **Search for edits to the start of the request.** Find any code that changes `system`, `tools`, or earlier messages. Anthropic advised doing this check before switching, because a request that failed the prefix check got a 400 error when `prefix_mismatch_behavior` was unset. That held on every account.
- [ ] **Search for `computer_20251124`.** This earlier computer use tool returned a 400 error with both models everywhere except Amazon Bedrock. The recommended fix was to move to the computer use toolset. A passing test on Bedrock therefore says nothing about the other platforms.
- [ ] **List every advisor tool pairing.** The pairing has an executor model and an advisor model. With Claude Fable 5.2 or Claude Mythos 5.2 as the executor, only those same two models were accepted as the advisor. Any other choice, including an unchanged Claude Fable 5.1 advisor, returned a 400 error.
- [ ] **List every place a conversation changes model.** No other model read the thinking blocks that these two models produced, so the API dropped the blocks on a switch. No error was returned, so an error log will not reveal this case, and it has to be found by reading the routing code.

Mark the migration "go" only when each box has an owner's answer for every platform that the application uses.